Project analytics in the Claude API are split by project type. Activity in classic projects comes from `/apps/chat/projects`, while activity in projects from the new projects experience comes from a separate route. If a Claude Enterprise administrator cannot find a classic project in the results, the likely reason is that the request went to that second route, the beta Get Project Usage endpoint (`GET /v1/organizations/analytics/projects`, which needs the `read:analytics` scope), and it leaves classic projects out.